**Bringing an OpenAI Apps SDK app to Claude**

Developers with an app on the OpenAI Apps SDK who want it to run in Claude can move it to the MCP Apps SDK in two ways. One is to tell a coding agent that has the MCP Apps skills to "Convert my OpenAI App to an MCP App", or to "Migrate from OpenAI Apps SDK". The other is to work through the MCP Apps migration reference. Afterward, one codebase can run in Claude and other hosts that support MCP Apps, though the `ui.domain` (sandbox origin) format differs by host.